**Self-test: customer-managed keys with Enterprise Frontier Safeguards**

Try these exercises on Enterprise Frontier Safeguards (EFS), in beta on Claude Platform, before reading each answer. A customer-managed key is an encryption key that you create yourself, used to encrypt your data.

**1. An engineer made a key in the company's key management service an hour ago. An admin can't select it under Encryption key for a workspace. Which step is missing?**

Creating the key is half of the job. It also has to be registered with Anthropic under **Encryption keys**, found on the Data retention page of the Claude Console with **Organization** selected. A workspace can select the key only after it has been both created and registered.

**2. A team proposes attaching its key for a week as an experiment, then removing it. Will that work?**

It won't, since attaching a customer-managed key to a workspace is permanent. The key also turns off some features. The team should read the limitations of customer-managed keys and what changes with a key before saving.

**3. An admin saves a key on a workspace that has been serving requests for months. Is the key in effect right away?**

Not necessarily. For a workspace that already serves traffic, the key can take up to a day after saving to take effect.

**4. The key is registered, but the workspace's Enterprise Frontier Safeguards card shows Ineligible. Where should the admin look first?**

The admin should read the tooltip on the **Ineligible** badge. It states why the card is marked that way and what to do.